**Passing a start timestamp to a GET usage report in cURL**

A value such as `2026-09-01T00:00:00Z`, a timezone-aware RFC 3339 timestamp, tells the Claude API's legacy Claude Enterprise token usage report where the date range begins. Since the endpoint is a GET and the value is a query parameter, the example cURL command uses the `-G` flag and supplies the pair through `-d`:

```bash
curl -G https://api.anthropic.com/v1/organizations/analytics/usage_report \
    -H "Authorization: Bearer $ANTHROPIC_API_KEY" \
    -d 'starting_at=2026-09-01T00:00:00Z'
```

The parameter carrying the timestamp is `starting_at`. Calls require a key scoped `read:analytics`, and `GET /v1/organizations/analytics/usage` is recommended for new integrations.